The monthly bill for a wedding-venue finder came in above the estimate. Its developer had counted the model's reasoning once per customer question, although the Claude Opus 5.5 agent checks a dozen calendars through the Messages API before it replies.

The estimate missed how interleaved thinking is charged. Interleaved thinking lets Claude reason again after a tool returns, so one turn can hold several rounds of thinking. Every round is billed twice over: first as output, and then as input for the rest of the turn.

A round that follows the second calendar check is therefore output once, and it counts as input on the requests that come later in the same turn. A corrected estimate for a task with many tool calls includes both charges for each round of thinking.